**Lecture notes: three separate questions about interleaved thinking**

Before relying on interleaved thinking, Claude's reasoning about one tool result ahead of its next step, a developer should ask three questions and answer each on its own terms.

**Is it listed for my model and platform?** Take the Haiku family on the Messages API. Claude Haiku 5.5 has Available status on Claude Models on Google Cloud (Google managed), Microsoft Foundry (hosted on Anthropic) and Microsoft Foundry (hosted on Azure). Claude Haiku 4.5 appears on those same three platforms, with Beta status.

**Must I opt in with a header?** Beta headers are how developers reach experimental features and new model capabilities ahead of their arrival in the standard API. For this feature the header is `interleaved-thinking-2025-05-14`, and it is the only one. It is used on the Messages API and is required for Claude Haiku 4.5 and Claude Opus 4.5. Both models also depend on the deprecated extended thinking, without which they do not interleave. A developer on Claude Haiku 4.5 therefore supplies two things, the header and extended thinking, while Claude Haiku 5.5 is not among the models that require the header.

**How is the feature classified for data handling?** It has Eligible status under two headings. For zero data retention the eligibility is qualified, because restrictions apply to Covered Models. For HIPAA the status is Eligible. One endpoint is named as applicable: `/v1/messages`.